Orange is a small manga startup in the entertainment industry, based in the Asia Pacific region. It uses Claude, through the Claude Platform, to deliver English-translated digital manga to a global audience. According to Anthropic's case study of the company, Orange automates complex translation tasks while preserving the natural dialogue and character voices that make manga unique.